**Shortest way to point the Anthropic client at a proxy under Bun?**

*A teammate told me proxy config in the TypeScript SDK looks identical on every runtime and sent me their undici code. I'm on Bun.*

Your teammate's code is the Node.js setup. In the Anthropic TypeScript SDK (`@anthropic-ai/sdk`), proxy settings always go in `fetchOptions`, the object for custom `fetch` options, but the option itself is specific to the runtime. On Bun, it's a `proxy` key whose value is the URL as a string:

```typescript
const client = new Anthropic({
  fetchOptions: {
    proxy: "http://localhost:8888"
  }
});
```

Change the address to match your proxy. Node.js uses a `dispatcher` built from `undici.ProxyAgent`, and Deno uses a `client` from `Deno.createHttpClient`. The SDK supports Bun 1.0 or later.